A student mapping out a path through the Model Context Protocol (MCP) project draws a ladder from Contributor to Member, Maintainer and Core Maintainer, then asks how many years it takes to reach the top title. No amount of time leads there. Lead Maintainer is the project's founding role, it is held for life, and it has no advancement path. Only the founders and their successors hold it.

A Lead Maintainer carries every duty and privilege of a Core Maintainer, such as stewarding the roadmap and voting on SEPs (Specification Enhancement Proposals). On top of that come additional powers set out in MCP's governance: the veto, the appointment and removal of Core Maintainers, and the ability to act alone. The student's ladder should therefore end at Core Maintainer, which is by invitation.